**Q: I'm on a Mac with Claude Code's sandbox turned on. Is there a way to let sandboxed commands clone a repo into my project folder?**

Yes, starting with Claude Code 2.1.346. That release added a macOS setting named `sandbox.allowNewRepositories`. When it is on, commands that run inside the sandbox can clone git repositories or create new ones inside your project. Two limits come with it. The changelog lists the setting for macOS, and the permission it describes covers repositories inside your project. If Claude needs to pull down a dependency's repository or start a fresh one in a subfolder while sandboxed, this is the setting to turn on.